An IT administrator at a logistics firm has sorted most engineers into groups, each with its own Claude Code configuration. A new hire hasn't been added to any group yet, and the administrator wonders which configuration that person will get.

In Anthropic's beta organization API, the answer is the RBAC Group default Claude Code managed settings. When the organization runs in `rbac_groups` mode, a member who belongs to no RBAC Group listed in `rbac_group_order` receives these default settings. Both conditions matter: the mode must be `rbac_groups`, and none of the member's groups can appear in `rbac_group_order`. The new hire, who has no group at all, meets the second condition. The defaults live at `/v1/organizations/claude_code/managed_settings/rbac_group_default`, where a GET request reads them and a POST request changes them.